A staff engineer named Tobias doubts that software working on its own can get real changes accepted into a company's codebase at any meaningful volume. A colleague asks him what number would change his mind.

One figure comes from Delivery Hero. The description of the Code with Claude London session "Building AI-native at enterprise scale: monday.com, Doctolib and Delivery Hero" says the company built an autonomous agent on Claude that was merging more than 100 pull requests a day. A pull request, or PR, is a proposed code change, and merging it makes it part of the codebase. The number is the session description's claim about Delivery Hero's own agent. Tobias can check the story against the recording, since the session also set out to cover where the companies' work broke.